For a film archive's cataloging agent, the model is fixed for now at Claude Opus 4.5, because the team's prompts were tuned on it. The hosting is still open. The agent searches for a reel, thinks over the match, and then pulls credits, so reasoning between those calls has to work.

That is interleaved thinking, and for Claude Opus 4.5 it is a beta feature of the Messages API. Claude Models on Google Cloud (Google managed) lists Claude Opus 4.5 in beta, as does Microsoft Foundry (hosted on Anthropic). On either one, the model interleaves only with the deprecated extended thinking and the beta header `interleaved-thinking-2025-05-14`.

Microsoft Foundry (hosted on Azure) does not list Claude Opus 4.5 for interleaved thinking at all; the only beta entry there is Claude Haiku 4.5. Of these three platforms, the archive should choose one of the first two.